Mei is writing a typed client library for her company's tools team, and she has reached a setting that names a geography for model inference. Should she accept any region string, or offer a fixed set of choices?

A fixed set is correct. In the Claude platform Workspaces API, the type is called `AllowedInferenceGeo`, and it has exactly two possible values:

```
AllowedInferenceGeo = "global" or "us"
```

Mei can therefore model it as an enumeration with two members, `"global"` and `"us"`. Both are written in lowercase, so her validation should compare against those exact strings. A dropdown in an internal form would need only the same two options, and any other string falls outside the `AllowedInferenceGeo` type.